**Q: My understanding is that Claude Code in VS Code can now open a diff next to the conversation so it stops covering the request, but only under certain window conditions. Do I have that right?**

You do. Claude Code 2.1.334 changed diffs to open beside the conversation so that they no longer hide the request. The change applies when Claude is alone in a local window of its own and that window is 800 px or wider. All of those conditions are part of the change: Claude has the window to itself, the window is local, and the width reaches at least 800 px.